**Who adds custom connectors on Team and Enterprise plans**

An Owner is the person who adds a custom connector (a remote Model Context Protocol, or MCP, server connected by URL) for a Claude Team or Enterprise organization. Members then connect to it with their own account. Enterprise plans add one more eligible role: a member whose custom role includes managing the organization's libraries. Any member without one of those roles can't add a custom connector and should ask an Owner.